A QA engineer at a game studio could not remember whether she had left a repeating test-fixing job running in Claude Code. She wanted to know what would happen if she tried to cancel something that wasn't there.

Her job came from the Ralph Loop plugin, which keeps handing Claude the same prompt through a Stop hook that blocks exit. The plugin's cancel-ralph command covers her case in its first step. It tells Claude to look for the loop's file using Bash:

```bash
test -f .claude/ralph-loop.local.md && echo "EXISTS" || echo "NOT_FOUND"
```

If the output is `NOT_FOUND`, Claude is told to say "No active Ralph loop found." The reading and removal steps apply only when the output is `EXISTS`, so with no file present the command deletes nothing.